The memory store is the Claude Managed Agents resource (beta) for long-lived agent knowledge. It is a collection of text documents that you attach to a session, and what it holds remains available to later sessions. Typical contents are a user's preferences, the conventions of a project, mistakes the agent made earlier, and context about the domain it works in. A session with no store attached starts from a fresh context by default, and any state the agent accumulated is lost once that session ends.